**Deprecated: `organization_id` in `role_mappings_removed` entries**

`organization_id` inside a `role_mappings_removed` entry is a deprecated string field. The `role_mappings_removed` array belongs to the `org_idp_connection_deleted` activity of the Claude Compliance API (GET `/v1/compliance/activities`) and lists the group-to-role mappings removed with an identity provider connection. The deprecated field names the organization that a mapping belonged to, with a value such as "org_01Ab...". Use `organization_uuid` in the same entry instead.